Six operations are covered by the methods that the Zoom plugin, in Anthropic's knowledge-work-plugins repository, lists for the React Native wrapper of the Zoom Meeting SDK: initializing the SDK, checking whether it is initialized, joining a meeting, starting a meeting, updating meeting settings and cleaning up. In that same order, the method names that correspond to these operations are:

```ts
initSDK(config)
isInitialized()
joinMeeting(config)
startMeeting(config)
updateMeetingSetting(config)
cleanup()
```